Two days of landscaping quotes were drafted between the backup and the rollback, and the garden-design firm's office manager fears that they've vanished. The firm's developer, who runs self-hosted Claude Managed Agents, was also about to clear a leftover database to free space.

That leftover is where the records are. The `_upgraded` database still holds what clients wrote between the backup and the restore. Dropping it can't be undone, so it stays until the firm is sure that nothing in it is needed.

Then, on Kubernetes, a database administrator connects to the `postgres` database and runs:

```sql
DROP DATABASE <database>_upgraded;
```

On Docker Compose, the command runs in the old Compose directory:

```bash
docker compose exec -T postgres sh -c 'psql -U "$POSTGRES_USER" -d postgres -c "DROP DATABASE ${POSTGRES_DB}_upgraded"'
```